**Polishing subtitles with no lookups**

A film-festival tool hands Claude draft subtitles to tidy up. The job involves only the supplied text, so the developer wants the agent unable to search or open web pages.

For a Claude Managed Agents agent defined as a file for `ant apply` (Anthropic's `ant` CLI, 2.18.0 or later), this is set in the YAML frontmatter at the top. The `tools` list names the toolset by type, sets a default permission policy, and disables the two web tools individually under `configs`:

```markdown
---
name: Subtitle Polisher
model: claude-sonnet-5-6
tools:
  - type: agent_toolset_20260401
    default_config: {permission_policy: {type: auto}}
    configs:
      - {name: web_fetch, enabled: false}
      - {name: web_search, enabled: false}
---

You tidy draft subtitles.
```

Both entries, `web_fetch` and `web_search`, get `enabled: false`. Running `ant apply` on the file syncs the setting to the Claude API.